Half of an approval feature is finished in a pottery studio's kiln-scheduling app. The PHP code notices when the agent holds an action, yet the developer is unsure which class builds the reply and which identifier belongs in it.

The Claude Managed Agents PHP SDK has a dedicated class for tool confirmations, `ManagedAgentsUserToolConfirmationEventParams`, in the `Anthropic\Beta\Sessions\Events` namespace. Its `with()` method takes two named arguments. `result` is `'allow'` or `'deny'`. `toolUseID` is the `id` of the paused `agent.tool_use` or `agent.mcp_tool_use` event.

```php
use Anthropic\Beta\Sessions\Events\ManagedAgentsUserToolConfirmationEventParams;

$confirmation = ManagedAgentsUserToolConfirmationEventParams::with(
    result: 'deny',
    toolUseID: $event->id, // the paused tool-use event
);

$client->beta->sessions->events->send($session->id, events: [$confirmation]);
```

The session ID goes to `send()` as its first argument, separate from `toolUseID`. This form assumes PHP SDK 1.0.0+; earlier versions require a `type:` argument on most `::with()` calls. In an unattended run, the answer should be `'deny'`.